Owen teaches high-school chemistry and pays for Claude's Pro plan. He wants to build a little quiz generator on the Claude API and has heard from a colleague that subscribers get some API usage included every month.

His colleague is describing the monthly API credits for the Claude Platform, and Pro subscribers can't get them. The credits are available on Max, Ultra, and Team plans only, including discounted Team plans; Free, Pro, and Enterprise plans aren't eligible. Max includes $100 a month and Ultra $200, while Team pools $20 per Standard seat and $100 per Premium seat, up to $500. If Owen moved to an eligible plan, he could claim after seven days on it by linking a Claude Console organization from claude.ai in a web browser.